The Models API, Message Batches API, Token counting API, prompt caching and PDF support all became available in the Claude API without a beta header on December 17, 2024. Respectively, these five features query available models, process large message batches asynchronously, calculate token counts before sending, cache and reuse prompt content, and analyze the text and visual content of PDFs.